An inventory of access built only from List Bundles can understate what exists in an organization's Slack setup. When Claude Tag creates a Bundle (a named set of access, for instance connectors and repositories) for a channel, Claude Tag manages it, and List Bundles skips it. The missing entries belong to the category of Bundles that Claude Tag manages, which the Claude Tag API omits. That API is a beta offered only to Claude Enterprise organizations.